Two jobs sit on the to-do list of an architecture studio's developer: adjust a setting for the service that lets Claude look up drawing sets, and move that service to newer container images. She wants neither to interrupt the architects, and she isn't sure where each one begins.

The service is an MCP tunnel in Claude Enterprise on one Docker Compose host. When its four conditions hold, the no-gap change starts a second Compose project before the first stops. Its opening step is to edit the files in `config/`, which she can skip if the edits are already made. That covers the setting.

Images take a different entry point. She starts at the "Upgrade to a new release" procedure, which verifies and prepares the release and sets the new images. It then sends her to the no-gap steps, run in one shell in the deployment directory.